**For the Claude API bash tool, I plan to launch a fresh shell for each command and throw it away afterward. Simpler that way. Any downside?**

You would lose the persistent state the tool is designed around. An application implementing the bash tool (`bash_20250124`) keeps one bash process alive across tool calls, and every command Claude requests goes into that same process. The working directory, the environment variables and any files a command creates are then still there for the next command.

Suppose Claude requests these two commands in consecutive calls:

```json
{"command": "export APP_ENV=test"}
```

```json
{"command": "echo $APP_ENV"}
```

The second prints `test` only if both ran in the same long-lived bash process. A throwaway shell would have dropped the variable.